**Q: What cron format do Claude Managed Agents deployments take, and what happens when the clocks change?**

A scheduled deployment uses standard 5-field POSIX cron (`min hour dom month dow`) at minute granularity, with `timezone` given as an IANA id:

```json
"schedule": {"type": "cron", "expression": "30 6 * * *", "timezone": "Europe/Berlin"}
```

The response returns `schedule.upcoming_runs_at` with the next fire times, which lets you confirm the schedule.

Daylight saving time follows the wall clock, meaning literal local time. A time that doesn't exist on the spring-forward day is skipped, and a time that repeats on the fall-back day fires twice. If a skipped or doubled run matters to you, avoid scheduling between 1 and 3 AM or use UTC.